Priya builds a support chatbot and has been guessing prompt sizes by dividing the character count by four. Her long conversations with tool definitions make the guess hard to trust. The Claude API's beta token-counting endpoint, `POST /v1/messages/count_tokens`, counts the tokens in a Message, including tools, images and documents, without creating the Message.

A successful call returns HTTP 200 with a small JSON object like this one:

```json
{
  "context_management": {
    "original_input_tokens": 0
  },
  "input_tokens": 2095
}
```

The number Priya wants is `input_tokens`, the total across the messages, system prompt and tools she sent. The nested `context_management.original_input_tokens` is the count before context management was applied. Her parser should also accept `null` for `context_management`, since the field can be either an object or null.